# Handover note: the vault behind our Claude Managed Agents deployment

You are taking over the vault, the store where Anthropic manages credentials on our behalf. Our agent definitions contain no secrets. An agent declares each MCP (Model Context Protocol) server with only `type`, `name` and `url`, and the session picks up credentials when it is created:

```json
{
  "agent": "agent_abc123",
  "environment_id": "env_abc123",
  "vault_ids": ["vlt_abc123"]
}
```

**Finding an entry.** How a credential is looked up depends on its category. Entries of type `mcp_oauth` or `static_bearer` are MCP credentials, keyed by `mcp_server_url`. Entries of type `environment_variable` are keyed by `secret_name`, which is simply the name of the environment variable.

**Adding an MCP server.** Create an `mcp_oauth` or `static_bearer` credential whose `mcp_server_url` matches the server's URL. No other route to MCP authentication exists, and the agent's `mcp_servers` array has no auth field. When the agent connects, the token is injected for you. An `mcp_oauth` token is also renewed automatically through the standard OAuth 2.0 `refresh_token` grant.

**Choosing the token.** Someone will eventually hand you a service's native API key and ask you to use it for that service's hosted MCP server. That is typically the wrong secret. MCP auth tokens and REST API tokens come from separate auth systems, and hosted servers such as `mcp.linear.app` and `mcp.notion.com` typically require OAuth bearer tokens.

**Recovering a value.** Do not treat the vault as a place to look secrets up later. The fields `token`, `access_token`, `refresh_token`, `client_secret` and `secret_value` are write-only, so no API response will ever show what was stored in them.